Reusing the same container over several `POST /v1/messages` calls, or loading up to 20 skills into a container, is done through one optional field of the Claude Messages API: `container`. When only the identifier matters, a plain string is accepted, as in this fragment with a placeholder value:

```json
{"container": "YOUR_CONTAINER_ID"}
```

Loading skills calls for the object form instead, where the list goes in `skills` and the container's identifier goes in `id`. Either of those two fields may be left out.